Lukas, a nurse, is moving abroad next month and will give up his old mobile number. His Claude account texts that number a code whenever he signs in with email, so he needs the codes redirected.

The number for two-step verification by text message can be changed, and Lukas should do it while his current number still receives texts.

1. Open claude.ai in a web browser and go to Settings > Account.
2. In the Two-step verification section, click "Change" beside Text message codes.
3. Type the new number and click "Text me a code."
4. Enter the six-digit code sent to the new number and click "Confirm."

Codes go to the new number afterward. It must be a mobile number from a supported location. The change is possible only shortly after signing in, and signing in again requires a texted code.